# How to archive a Bedrock Managed Agents agent with curl

These steps archive an agent through the beta Archive Agent endpoint of Claude Managed Agents on Amazon Bedrock, following Anthropic's example request.

**Step 1: Identify the agent.** Put the agent's unique identifier in the shell variable `AGENT_ID`. It fills the string path parameter `agent_id`, which is the only path parameter that the endpoint takes.

**Step 2: Choose the region.** Set `AWS_REGION`. The request travels to the regional AWS host `https://bedrock.$AWS_REGION.amazonaws.com`, and the same variable appears again in the signing option.

**Step 3: Supply AWS credentials.** The example authenticates with AWS Signature Version 4 (SigV4), the AWS request-signing scheme. Set `AWS_ACCESS_KEY_ID`, `AWS_SECRET_ACCESS_KEY` and `AWS_SESSION_TOKEN`. The key pair goes into `--user`, the signing scope goes into `--aws-sigv4`, and the session token is sent in the `x-amz-security-token` header.

**Step 4: Send the request.** No request body is included.

```bash
curl https://bedrock.$AWS_REGION.amazonaws.com/anthropic/v1/agents/$AGENT_ID/archive \
    -X POST \
    -H 'anthropic-version: 2026-10-21' \
    -H 'anthropic-beta: managed-agents-2026-04-01' \
    --aws-sigv4 "aws:amz:$AWS_REGION:bedrock" \
    --user "$AWS_ACCESS_KEY_ID:$AWS_SECRET_ACCESS_KEY" \
    -H "x-amz-security-token: $AWS_SESSION_TOKEN"
```

**Step 5: Read the reply.** Status 200 comes with a JSON `BetaManagedAgentsBedrockAgent` object, the type that describes a Managed Agents `agent` on Amazon Bedrock. Its `id` and `name` fields show which agent the reply describes. In the example response they are `agent_011CZkYpogX7uDKUyvBTophP` and `My First Agent`.